# Claude Science: An Overview

Claude Science is a beta feature that equips Claude with tools for scientific research. Three examples show its range. With it, Claude can write analysis code and then run that code. It can search scientific databases. It can also connect to remote compute, meaning computing resources that sit somewhere other than the researcher's own machine.

## Results carry their history

A notable property of Claude Science concerns what happens to the output of this work. Each result is saved together with a record of how it was made. A researcher who returns to a saved result therefore has two things in hand: the result itself and an account of how it was produced.

## Where it is used

Claude Science has been available as a standalone desktop app. Access is now moving out of that separate app and into Claude itself, and the address for using it there is claude.ai/science.

## Check your understanding

1. *What is the release status of Claude Science?* It is in beta.
2. *Name three things its tools let Claude do.* Write and run analysis code, search scientific databases, and connect to remote compute.
3. *What is stored alongside a result?* A record of how that result was made.
4. *Which address opens Claude Science inside Claude?* The address is claude.ai/science, since access is shifting there from the standalone desktop app.